The Directory in Claude Cowork is where teammates see a plugin after it has been published through their organization's private marketplace, the catalog of company-approved plugins that an admin manages. The plugin shows up there with a label saying it comes from their company. It sits alongside the public Anthropic plugins, so both kinds appear in the same place.